A Git repository can act as a plugin marketplace in Cowork if it contains plugin packages. This lets you share plugins without publishing them to the public catalog. For a marketplace that you add yourself, Cowork supports repositories on GitHub, including GitHub Enterprise. Repositories on GitLab and Bitbucket also work when they are public.